**Q: Why do open Safety Cases matter when all I want is to delete a user profile? The customer could reply later, couldn't they?**

A later reply may go unread. Deleting an Enterprise Frontier Safeguards (EFS) customer's user profile requires archiving its linked workspaces, and archiving detaches each workspace's bucket. After the bucket is detached, Anthropic might not read a response to a Safety Case.

So handle two things before any archiving on Claude Platform. Stop every request that carries the customer's user profile ID. Then have the customer respond to their open Safety Cases, and wait until those cases close. Archiving can't be undone, so there's no reversing it if a case turns out to be still open.